**Questions and Answers: The Data Behind Onfire's Claude Connector**

*What is Onfire?*
It is an AI revenue-intelligence platform aimed at go-to-market (GTM) work for technical buyers, and it is available as a connector on the Claude marketplace.

*Does Onfire rely only on its own data?*
No. By Onfire's account, its Account Intelligence Graph combines Onfire's proprietary external data with the customer's first-party data. The examples given for first-party data are CRM (customer relationship management) data and trial signups.

*What does the external data cover?*
Onfire's listing says that it spans the public footprint of 50M+ engineers, activity in communities and at events, granular technographics, and buying signals in real time.

*Are anonymous posters included?*
Yes. The listing states that the real-time buying signals include users posting anonymously.

*What does the graph produce?*
Onfire describes the combined data as refined by AI, with the aim of surfacing high-intent buyers and ICP-fit accounts, meaning accounts that match an ideal customer profile.

*Which connector tools deal with datasets?*
Four tools have datasets in their names: `list_datasets`, `describe_dataset`, `query_datasets` and `download_dataset`.

*Which tools are named for the schema, the tenant or Onfire itself?*
The connector includes `describe_onfire_schema`, `ask_onfire` and `load_onfire_guide`, along with the tenant tools `get_current_tenant` and `get_tenant_settings`. It also provides a tool called `resolve_insights`.